**On-demand compaction on Amazon Bedrock's Messages API**

On-demand compaction, in which a request with the `compaction` parameter returns a conversation summary in place of a reply, is in beta (`compact-2026-09-04`) on Amazon Bedrock's Messages API. It is available there for Claude Fable 5.1, Claude Mythos 5.1, Claude Fable 5, Claude Mythos 5, Claude Opus 5.5, Claude Opus 5, Claude Opus 4.8, Claude Opus 4.7, Claude Sonnet 5.5, Claude Sonnet 5, and Claude Haiku 5.5. Amazon Bedrock (bedrock-runtime) has a separate model list.